**Installing the MCP Apps skill in Claude Code**

Claude Code can install the MCP Apps skill (`create-mcp-app`) directly with two `/plugin` commands, run in this order:

```
/plugin marketplace add modelcontextprotocol/ext-apps
/plugin install mcp-apps@modelcontextprotocol-ext-apps
```

The skill is a folder of instructions and resources that teaches the agent to scaffold MCP Apps, which are interactive UI applications for the Model Context Protocol (MCP). These two commands are the installation method for Claude Code users.